**Get Skill and Delete Skill**

Get Skill and Delete Skill are the endpoints of the Claude platform's Skills API that address a single skill by its identifier. Both use the path `/v1/skills/{skill_id}`, in which `{skill_id}` stands for that identifier. Get Skill is called with the **GET** method, while Delete Skill is called with the **DELETE** method.

```
GET    /v1/skills/{skill_id}    Get Skill
DELETE /v1/skills/{skill_id}    Delete Skill
```